Research, the Claude app feature that Anthropic announced on April 15, 2025, has Claude operate agentically, meaning that Claude steers the investigation itself. According to Anthropic, Claude conducts multiple searches that build on each other and determines exactly what to investigate next. It also explores different angles of the user's question automatically and works through open questions systematically.